**`SdkModel.php` and `src/Core/Conversion/` in the Anthropic SDK for PHP**

Two locations in the anthropics/anthropic-sdk-php repository are named as written by the code generator:

```
src/Core/Concerns/SdkModel.php
src/Core/Conversion/
```

Because the generator writes them, the repository's `REVIEW.md` tells code reviewers to report a change to either one as "Important", alongside functional bugs. The rule sits under the heading "This repository's own rules".